Claude Code offers teams and organizations six ways to configure access. Claude for Teams or Claude for Enterprise is the option recommended for most teams. The other five are the Claude Console, the Claude apps gateway, Amazon Bedrock, Google Cloud's Agent Platform, and Microsoft Foundry. The last three are cloud providers, and the Claude apps gateway is a gateway that the organization hosts itself.